Suppose an MCP server already exposes the tools you want Claude to call, and you are about to write adapter code for an agent on the Claude API. Skip that work if you use the Python, TypeScript, Java, Go, Ruby, PHP or C# SDK. Those seven convert MCP server tools into tools for the tool runner, the beta SDK helper that runs the tool-calling loop for you.